# Incident review: rejected runs after a model retirement on AWS

This illustrative review follows a scheduled deployment, the Claude Managed Agents beta feature that starts agent sessions on a cron schedule, running on Claude Platform on AWS.

**Symptom.** A daily inventory summary stopped arriving. The deployment showed as active, yet every scheduled trigger left a run with the error type `session_creation_rejected_error`.

**Cause.** The advisor configured on the agent used a model that had been retired. A retired model anywhere among the deployment's agent version, its advisor, or the agents that it lists makes scheduled triggers fail. The usual result is one failed run with `error.type: "unknown_error"` and a paused deployment. Claude Platform on AWS differs: the deployment remains active and records a rejected run at each trigger until it is fixed. The team's alert looked only for paused deployments, so it stayed silent.

**First attempt.** An engineer updated the agent to deal with the retired model, and the failures continued. A deployment holds on to the single agent version that it runs, whatever edits the agent receives afterward.

**Fix.** The engineer updated the deployment with the Python SDK, passing the existing agent ID again so that it moved to the latest version:

```python
client.beta.deployments.update(
    deployment.id,
    agent="agent_01ghi789",
)
```

The C# and Go SDKs call this field `Agent`.

**Procedure adopted.** For a retiring or retired model, or an archived subagent, the order is:

1. Change the agent: make the model changes, or remove or replace the subagent.
2. Resend the agent ID in a deployment update.
3. Unpause the deployment if it is paused. For a retired model on AWS, the first two steps are the ones required.